An agent loop that executes every unanswered tool call it finds will do the wrong thing after a refused turn passes to another model. Before executing a call, check where it sits. If it lacks a result and a `fallback` block follows it in that `assistant` message, leave it unexecuted, since the Claude API skips it. Resumable Messages (beta, header `resumption-2026-10-08`) refers to this as a skipped call.